**Measuring the full duration of a streamed Claude response**

To see how long a streamed Messages API response took from start to finish, read the duration of the request's OpenTelemetry span in a Claude Python SDK trace. The clock keeps running after headers come back and stops once your code finishes reading the stream or closes it. In one traced stream from `claude-sonnet-5-5`, the duration was 1.47s while `gen_ai.response.time_to_first_chunk` was about 0.46 seconds. The span that carries this timing is `anthropic.messages.create`, of kind CLIENT. Because the tracing feature is in beta, that name may differ in later versions.